Women of Childbearing Potential is abbreviated WOCBP, Upper Limit of Normal ULN, and Corrected QT Interval QTc. Left Ventricular Ejection Fraction is shortened to LVEF and Creatinine Clearance to CrCl. Absolute Neutrophil Count appears as ANC, Aspartate Aminotransferase as AST, and Alanine Aminotransferase as ALT. Each of these eight clinical or laboratory pairings is a sample entry under Section 10.14 (Abbreviations) of `04-protocol-operations.md`, a file of the clinical trial protocol skill in Anthropic's life-sciences repository on GitHub.